**Q: We're reorganizing our memory stores. My understanding is that I can edit `memory_store_id` on an `anthropic_beta_bedrock_memory` and Terraform will update the existing memory in place. Correct?**

No, that argument cannot be updated in place. In the Anthropic Terraform provider, changing `memory_store_id` replaces the `anthropic_beta_bedrock_memory` resource, meaning that Terraform destroys it and re-creates it.

The argument is required, and it holds the ID of the memory store to create the memory in, a string of the form `memstore_...`. A memory is a text document at a path inside one store, so if you point the resource at a different `memstore_...` ID, expect a destroy and a re-create instead of an edit to the memory you already have.